# Code review: OAuth handling in a TypeScript MCP server for Claude

This review covers an Express server built on `@modelcontextprotocol/sdk` that identifies Claude by a Client ID Metadata Document (CIMD), the registration document fetched from Claude's `client_id` URL.

**Comment 1: redirect check in `/authorize`**

```ts
const ok = redirect_uris.includes(redirect_uri);
```

An exact match alone will reject Claude Code. It is a native client that binds an ephemeral port at runtime, so its `redirect_uri` contains a port this check can't know beforehand. Please compare loopback IP values such as `http://127.0.0.1/…` and `http://[::1]/…` with the port ignored, following RFC 8252 section 7.3. Give `http://localhost/…` the same treatment. Section 8.3 of that RFC discourages `localhost`, but Claude Code declares it in its CIMD, so we accept it for compatibility.

**Comment 2: unauthenticated call to `get_my_orders`**

```http
HTTP/1.1 200 OK

{"jsonrpc":"2.0","result":{"isError":true,"content":[{"type":"text","text":"Please sign in"}]},"id":1}
```

This is a tool error inside a successful HTTP response, and it doesn't start sign-in in Claude. A protected tool called without a token should get `401 Unauthorized` with a `WWW-Authenticate` header that carries `resource_metadata`.

**Comment 3: step-up challenge names only the missing scope**

```http
HTTP/1.1 403 Forbidden
WWW-Authenticate: Bearer error="insufficient_scope", scope="orders:write"
```

The format is right for asking Claude to re-authorize a signed-in user. However, our users at this point also rely on scopes from an earlier step-up, and those aren't reliably carried forward into the next one. Add every scope the user still needs to the `scope` parameter next to `orders:write`. The MCP specification recommends this, and it means we aren't counting on the client to remember the others.